Being ineligible for free research credits does not shut a researcher out of the Claude API. Someone whose field lies outside AI safety and alignment cannot currently get free credits from Anthropic's External Researcher Access Program, yet Anthropic welcomes research from every discipline. The way forward for such a study, in countries where Claude is officially available, is to purchase API credits and run the work on Anthropic's platform.